**Questions and answers: efficiency at scale in Block's use of Claude Fable 5**

The answers report what Bradley Axen, Head of AI Capabilities at Block, told Anthropic in October 2026.

*Did handing work to smaller models lower quality?*
Early results said no, according to Axen. In Block's code migrations, Claude Fable 5 acted as orchestrator, the model that plans and directs others. It used frontier tokens for complex upfront planning and then pushed a higher percentage of tokens to smaller worker models, without a drop in quality. A given migration might see a thousand Fable-orchestrated pull requests (PRs) merged.

*How large did the jobs get?*
Axen's hardest cases were migrations of multiple thousands of PRs, with Fable orchestrating the entire system, and stopping a codebase of roughly a million lines from growing tech debt every day. Record PR volume meant faster debt, so Block ran agents on daily or weekly passes to find things to clean up and consolidate.

*Is higher effort simply more of the same model?*
Axen did not think so. He felt a model at xhigh effort is almost a different model from itself at medium, and said, "Fable on low might just be better than another model on xhigh." He treats models and effort levels as a grid to optimize against. Each use case Block benchmarks is checked at every effort level of every model.

*Are single-conversation tools enough?*
Axen argued that orchestration needs new tools, since such interfaces can't keep up with one person working with 45 agents. Block has multi-agent workflows in Buzz, its open-source workspace for human-agent teams. It expects a future of multiple people talking to many agents, with the organization assigning efficient models to routine tasks and frontier models to bigger problems.